The `/pre-meeting` skill in Anthropic's Claude for Financial Advisors plugin has a placement rule for underperformance. When a client's portfolio trailed its benchmark, the skill tells Claude to put that fact first in the prep doc's Portfolio Review tables and at the top of Talking Points, together with an honest explanation rather than burying it. The skill's stated reason is that advisors lose trust by dodging it.